**Q: We brainstorm in meetings and then nobody wants to write up the notes afterward. Does Claude have anything for that kind of session?**

Claude Whiteboards is meant for it. Anthropic describes it as a digital whiteboard that a team can use to lay out and organize ideas together in a meeting. Once the ideas are on the board, the team can ask Claude to summarize the findings. Claude Whiteboards is one of three new artifact types that Anthropic introduced in its article "More ways to work with Claude: Sheets, Whiteboards, and Interactive Connectors," the other two being Claude Sheets and Claude Data.